The legal-builder-hub `cold-start-interview` skill, in anthropics/claude-for-legal, instructs Claude to advise connecting a research tool before the first installed skill that cites authority, if one of the installed plugins needs such a tool. Without one, skills will flag every citation as unverified. How the connection is made depends on the product. In Cowork it is done under Settings → Connectors, and in Claude Code the user authorizes the tool when a skill prompts them.